Picture an agent whose tool call runs so long that its next Claude API request begins over 5 minutes after the previous one. With a 5-minute cache lifetime and a breakpoint ending each request, that request is priced as writing its entire prompt, just like the opening request of an attempt. All other requests read the prior prompt from the cache and write only what is new. Anthropic used this billing model, with Claude Opus 5.5 list prices and model tokens alone, to price its elapsed-time clock measurements.